Consider a device where Claude Desktop reaches two gateway routing aliases that sessions don't recognize, one backed by a model with a 500,000-token window and the other by a model with a larger one. Both aliases would default to 200K tokens, and both receive the same declared window, so the right number is the lower one, `500000`. The variable carrying that shared number is `CLAUDE_CODE_MAX_CONTEXT_TOKENS`, which covers all IDs of that kind on the device at once.